A blank panel during a long chain of tool calls can make a working agent seem stuck. A similar gap appears after a change of model, if the remarks that used to show as text between calls no longer do. Both situations call for a status line per step that reports Claude's findings and next action while its reasoning stays hidden. On the Claude Messages API, with a supported model such as `claude-mythos-5-2`, progress updates supply that line once the request sets `thinking.display` to `"updates"` and sends the `thinking-display-updates-2026-08-18` beta.